Getting a finished spreadsheet, slide deck, document or PDF back from Claude, instead of only a text reply or an in-app artifact, became possible with a release that Anthropic announced on September 9, 2025. The announcement, titled "Claude can now create and edit files", covered Excel spreadsheets, PowerPoint decks, documents and PDFs in both Claude.ai and the desktop app. Users supply a description and relevant data and receive files that are ready to use. The capability is known as file creation.